A user tells the coordinator early on to ignore drafts older than last quarter, and a delegated worker later processes those drafts anyway. In a Claude Managed Agents (beta) multiagent session this is expected if the instruction was never passed along: conversation history stays with the agent that had the conversation, and tools are not shared either. Only the filesystem is common to all agents. The boundary responsible is the thread, the context-isolated event stream that each agent runs in.